**Q: I wrote a Go helper around the Anthropic SDK that treats every connector-related call as taking `connectorID`. They all use that same argument, right?**

They don't. The beta organization resources in anthropic-sdk-go name two different identifiers. `client.Beta.Organization.Connectors.Get` and `client.Beta.Organization.Connectors.RBACRoles.List` take `connectorID`, which fills the path parameter `connector_id`. The single-item methods of `client.Beta.Organization.ConnectorRequests` and `client.Beta.Organization.ConnectorRequestBlocks` take `directoryConnectorID`, which fills `directory_connector_id`.

The paths show the difference. Compare GET /v1/organizations/connectors/{connector_id} with GET /v1/organizations/connector_requests/{directory_connector_id} and GET /v1/organizations/connector_request_blocks/{directory_connector_id}. Both arguments are plain Go `string` values, so the compiler will accept either one in either position. Keep them as separately named values in your helper.